A legal operations lead is rolling out tools to four teams, covering patents and trademarks, disputes, privacy and product launches. She wants to write one set of onboarding instructions instead of four.

In Anthropic's Claude for Legal repository, the ip-legal, litigation-legal, privacy-legal and product-legal plugins share two commands. Each has `cold-start-interview`, which learns the team's practice, and `matter-workspace`, which manages matter workspaces at the practice level. Commands are invoked in the form `/<plugin>:<command>`, so only the prefix changes between teams:

```
/ip-legal:cold-start-interview
/litigation-legal:cold-start-interview
/privacy-legal:matter-workspace
/product-legal:matter-workspace
```

The interviews differ in content. The ip-legal one learns IP practice and posture, litigation-legal covers risk, landscape and house brief style, privacy-legal learns the privacy practice, and product-legal connects the launch tracker and learns calibration. Her instructions can also note that every plugin output is a draft for attorney review.